**I heard that close to nine in ten Quantium employees use AI every day. Is that right?**

That's right, going by Anthropic's case study on Quantium, the data analytics and AI consulting firm. It reported that 89% of Quantium's team members used AI daily in their work. The other headline result in the same case study concerned client work: with Claude, complex client proposals took hours instead of weeks. Both figures are results as reported in Anthropic's case study of Quantium's company-wide rollout of Claude to its 1200+ team members.